Oleg hosts the website of a book club that meets through Zoom calls embedded in the page. Members complain that they can't see everyone in a grid or replace the room behind them with a picture.

Both features depend on SharedArrayBuffer, a browser feature. In the Zoom Meeting SDK for Web, SharedArrayBuffer is required for 720p video, gallery view and virtual background, according to the Meeting SDK web reference in the Zoom plugin for Claude. Oleg can test whether it is available:

```javascript
const sabAvailable = typeof SharedArrayBuffer === 'function';
```

If the result is false, his server needs to send the COOP/COEP headers, short for Cross-Origin-Opener-Policy and Cross-Origin-Embedder-Policy:

```
Cross-Origin-Opener-Policy: same-origin
Cross-Origin-Embedder-Policy: require-corp
```

Oleg adds both headers to his server configuration and runs the check again.